**Gate 3 cannot be confirmed in advance**

Gate 3 in the `rfq-to-quote` skill of the Claude for Manufacturing plugin separates showing the estimating model from confirming it: "The turn that shows the model does not also confirm it." A request made before the model was on screen, such as "build it and go straight to the price", is classed as generic continuation. It does not count as a Gate 3 yes. The skill treats an explicit override, where the estimator says to quote on the unconfirmed model, as a different case.